An effective spend limit row's `amount` takes one of three forms in the Claude Enterprise Spend Limits API. A positive value is the member's cap in minor units such as cents, `null` means unlimited, and `"0"` means included usage only. A scan for members near their cap divides only when the cap is positive and counts `"0"` as already at the limit. In Python, with `null` arriving as `None`:

```python
from decimal import Decimal

amount = effective_limit.amount
if amount is None:
    flagged = False
elif Decimal(amount) == 0:
    flagged = True
else:
    flagged = Decimal(effective_limit.period_to_date_spend) / Decimal(amount) >= Decimal("0.8")
```